Nadia is tuning the tone of an infrastructure agent. Each time she changes a sentence of her instructions, she starts a fresh conversation and replays ten minutes of setup, because a resumed one ignores her edit.

The Claude Agent SDK's `snapshot` field removes that chore. Claude Code normally records the system prompt on a session's first request and reuses it. Setting `snapshot` to false on the object form turns recording off, so the prompt is rebuilt on every request and each edit reaches a resumed session:

```python
system_prompt={
    "type": "preset",
    "preset": "claude_code",
    "append": "Keep status updates to two sentences.",
    "snapshot": False,
}
```

The field exists on the preset and custom forms of `system_prompt` (Python) and `systemPrompt` (TypeScript). It requires `claude-agent-sdk` v0.2.153 or later, or `@anthropic-ai/claude-agent-sdk` v0.3.257 or later. Nadia uses it only while iterating, since recording should stay on in production.